Retiring a fixed thinking budget from Claude API code starts with deleting the `budget_tokens` field, which belongs to the deprecated extended thinking mode. With the budget gone, an effort level takes over as the control for depth and cost, so pick one. The `thinking` type then becomes `"adaptive"` in place of `"enabled"`. The request now uses adaptive thinking, and some of its behavior will differ from what the budgeted version did.